If a team wants Claude's Slack answers to rest on its runbooks, design docs, and earlier decisions, the admin should connect a tool like Confluence, Notion, or Google Drive with read access. Claude Tag groups these as knowledge and docs connectors. For account questions that depend on customer state and pipeline, the admin connects Salesforce, Gong, or HubSpot, again with read access. Those belong to the go-to-market category.